**`xhigh` and `max` effort are incompatible with disabled thinking on Opus 5**

`xhigh` and `max` are the `output_config.effort` levels above `high`, and on Claude Opus 5 neither can be combined with thinking turned off. A Messages API body that pairs one of them with `"thinking": {"type": "disabled"}` gets a 400 error. At `high` or any lower level, Opus 5 accepts the disabled setting. These fields, for example, are rejected together:

```json
"thinking": {"type": "disabled"},
"output_config": {"effort": "max"}
```